No guarantee against a lawsuit comes with a termination review from Anthropic's employment-legal plugin; the stated aim is to lower risk by spotting the obvious problems. Release rules and jurisdiction rules are not recited from memory either, because each one is to be researched and cited when the review is carried out. Both disclaimers belong to the `termination-review` skill in the claude-for-legal repository, which lists them among the things it does not do.